**Q: Am I right that every figure a claude-for-manufacturing skill reports should say where it came from, even one pulled straight from an export?**

Yes. The contract for the plugin's consolidated dataset, the workbook emitted by `data-consolidate`, says to always name which source a number came from. Every tab carries two columns for this purpose: `source_system` names the originating system, and `source_ref` holds the file and row or the connector record ID. One `production_output` row in the contract's worked example has these values:

```
source_system: mes_export
source_ref: prod-output-20260907.csv:412
```

A figure that a skill reads from a raw export instead of the dataset carries its file and row in the same way.